**`continue_unthreaded` and a second `thread_not_found`**

`continue_unthreaded`, a value of the `unsupported_request_behavior` option on the SDK thread helper for Claude API message threads (beta), covers more than `thread_unsupported_request` errors. It also applies after a replay, in which the helper resends the full conversation in a new create request. If the first continue request following that replay returns `thread_not_found` once more, the helper stops using `thread`, since the API might be unable to store that conversation. A helper created without this setting replays on every turn in the same situation.